**Exercise: predict what the `ant` CLI does**

Each item describes a call to Anthropic's `ant` CLI for the Claude API. Commands under `beta:` work with beta resources. Decide the outcome before reading the answer.

**1.** `agent.yaml` sets `name: Draft` and lists two tools. You run `ant beta:agents create --name "Final" --tool '{type: agent_toolset_20260401}' < agent.yaml`.

*Answer:* Body and flags are merged. The name is `Final`, since a flag overrides the same top-level scalar. The agent has one tool rather than three, because a flag for an array field swaps out the whole stdin array.

**2.** The same file sets `model: claude-opus-5-6`, and you add `--model '{id: claude-sonnet-5-6}'`.

*Answer:* The result can't be predicted safely. `model` is an object here, and the winner can differ between `ant` versions. Set it in one place only.

**3.** A JSON body on stdin copies a user's text into `system`, and the text is `@notes.txt`.

*Answer:* `ant` takes the string as an `@file` reference and sends the contents of that local file. Text you don't control needs its leading `@` escaped, as `"\\@notes.txt"` in JSON.

**4.** A stdin body arrives too late for `ant` to read, and the command still succeeds.

*Answer:* No required field was missing, so the request went out without the body and without any warning. Had one been missing, the usual result would be a `Required flag` error.

**5.** You run `ant beta:agents list --transform id --format jsonl`, then repeat it with `--format raw`.

*Answer:* In the first run, the GJSON path `id` is applied to each agent. In the second, it is applied to the whole page instead.